**Q: The reference list is just for published papers and books, so the package insert doesn't get cited there. That's how the anthropics/healthcare protocol template works, isn't it?**

No, product documents belong in the list too. Section 11, References, of the clinical trial protocol template in Anthropic's anthropics/healthcare repository says to include citations to product information such as the manufacturer's Investigator's Brochure (IB), the package insert and device labeling. For these documents the template names three details to give: the date accessed, the version number and the source of the product information. A drug protocol that refers to a package insert, for instance, would cite it with all three.